Searching the installed Anthropic library for anything related to MCP turns up nothing for a developer working on a real-estate listings assistant in Java. Plain Claude calls already work, and she is about to write her own glue code.

The Anthropic Java SDK does offer client-side MCP helpers, but they live in an add-on, a separate artifact called `anthropic-java-mcp`. It goes next to the core `anthropic-java` library, which stays because it provides `AnthropicOkHttpClient`, and both take the same version. In Maven:

```xml
<dependency>
    <groupId>com.anthropic</groupId>
    <artifactId>anthropic-java</artifactId>
    <version>3.27.0</version>
</dependency>
<dependency>
    <groupId>com.anthropic</groupId>
    <artifactId>anthropic-java-mcp</artifactId>
    <version>3.27.0</version>
</dependency>
```

The Gradle equivalent:

```kotlin
implementation("com.anthropic:anthropic-java:3.27.0")
implementation("com.anthropic:anthropic-java-mcp:3.27.0")
```

Before building, she should check which Java version `anthropic-java-mcp` requires; Anthropic's Client-side MCP helpers guide states it.